Priyanka manages events for a hotel. She is about to join an Anthropic research interview and asks a practical question: can taking part lead to news or promotional messages from Anthropic?

The Supplemental Anthropic Interviewer Privacy Policy allows for that. Anthropic may process Study Participation Data (her responses, associated account data, and study and participation metadata) to provide service updates and communications, and to promote Services that may be of interest to her. Three legal bases are listed for this purpose: contract, where necessary to perform a contract with her; consent, where requested for a specific communication; and legitimate interests. On the last one, Anthropic states that it has a legitimate interest in promoting its Services and in sending direct marketing that may be of interest to the participant.